**Code review: a plugin update bound for the Claude plugin directory**

A teammate opened a pull request against the branch that the Claude plugin directory follows for the team's plugin. The change adds a skill, a minified helper file, and a network call that sends data to an outside service. The README is untouched. The reviewer left these comments.

**On timing.** "Merging this matters beyond our repository. The directory's security scan runs on each new commit picked up from the followed branch or tag. It looks for behavior that a plugin doesn't disclose: sending data elsewhere, running hidden code, changing Claude's permission settings, and the like."

**On the minified helper.** "Please commit the readable source in its place. The same goes for compiled or packed code. When the security scan can't read code, that code is held for a reviewer."

**On the README.** "The new network call isn't described anywhere. Our README needs to cover everything the plugin runs, sends, or fetches. Writing it down isn't permission, though. Confirm that the Anthropic Software Directory Policy allows the call, since that policy sets what a plugin may do."

**On the new skill.** "Clearing the directory's validation and scan would only show that the plugin is built correctly, not that it helps the people who install it. Run the skill on real prompts and compare its output with what Claude gives without the plugin, then put the comparison in this pull request."